**Lost track of my key. Can I read it back out of an `ant` debug trace?**

*`ant` still works on my laptop, so it has a credential from somewhere. My plan was to turn on `--debug` and copy the key from the request headers.*

That plan won't work, because the `ant` CLI redacts API keys in what `--debug` prints. The CLI sends the key to the Claude API in the `Authorization` header, and the trace does list that header, but a placeholder stands where the value would be:

```text
Authorization: Bearer <REDACTED>
```

From this line you can tell that the header was part of the request. You can't tell what the key is, so you will have to find it somewhere other than the trace.